`org_compliance_api_settings_updated`, `org_connector_domain_guard_updated`, `org_domain_sso_enforcement_updated`, and `org_sso_toggled` form the complete set of setting changes that the Compliance API Activity Feed copies from the parent organization to linked organizations. Each is a security setting change, and every organization that the setting applies to gets a copy. One exception exists: when the change was made from one organization's settings page, that organization has the original activity instead of a copy.